# Questions and answers on cell values from the Snowflake SQL API v2

These answers reflect the snowflake-api skill in Anthropic's claude-tag-plugins repository. They concern `data[]`, the array of result rows in a response.

**Why does a number arrive in quotation marks?**
Cells in `data[]` are JSON strings no matter what the column type is, and NULL is the one exception. A `fixed` or `real` column yields numeric strings such as `"42"` or `"3.14"`, a `boolean` column yields `"true"` or `"false"`, and a `binary` column yields hex.

**How is NULL represented?**
That depends on the `nullable` query parameter of `POST /api/v2/statements`. Under its default of `true`, SQL NULL is JSON `null`. Under `nullable=false`, it becomes the string `"null"`.

**Why is a `variant` value not nested JSON?**
Values of type `variant`, `object` and `array` are JSON text held inside a string. They have to be parsed again, for instance with a second `jq` pass.

**What unit do dates use?**
A `date` is an integer count of days since the epoch, written as a string, such as `"18262"`.

**What unit do times and timestamps use?**
They use seconds with 9 decimal places, as in `"82919.000000000"`. For `timestamp_ltz` and `timestamp_ntz` the count starts at the epoch, and for `time` it starts at midnight.

**What is the second number in a `timestamp_tz` value?**
It is an encoded timezone offset that follows a space. The offset in minutes equals that number minus 1440, so `"1616173619.000000000 1500"` carries an offset of 60 minutes, written `+0100`.